Zero data retention is an example of a restricted compliance configuration, and organizations with such a configuration can't turn Claude off through the Claude Tag API (beta, Claude Enterprise only). Removing a Slack channel from Claude Tag usually needs Claude off, but their removal requests go through even while Claude is on. They remain subject to the two `400` cases without an `error_code`: group direct messages, and channels with certain settings that an organization owner manages in claude.ai. Those block every organization, with Claude on or off.